**Q: Can one response model mix strings, child objects, and an array of objects? And do all the fields need defaults?**

Yes to mixing, no to defaults everywhere. With structured outputs in the Anthropic Python SDK, where Claude's response follows the Pydantic model you pass as `output_format`, one class can hold all three kinds of field:

```python
from pydantic import BaseModel


class Payload(BaseModel):
    message: str


class APIError(BaseModel):
    code: str
    detail: str


class Metadata(BaseModel):
    request_id: str


class APIResponse(BaseModel):
    status: str
    data: Payload
    errors: list[APIError] | None = None
    metadata: Metadata
```

`status` is a plain string, `data` and `metadata` are nested objects, and `errors` is a list of nested objects. Only `errors` has a default, which is `None`. The other three fields are declared without one. The model works with `client.messages.parse` on `claude-opus-5-6`.